An administrator supports developers on several Claude Code versions. All of them deny reads on a vendored library folder, but they report different results when Claude tries to change files there, and he wants to know what each machine enforces.

The reach of a `Read` deny rule grew over time:

* Before v2.1.208, only an `Edit` deny rule blocked edits.
* From v2.1.208 until v2.1.228, a `Read` deny rule blocked the Edit tool only, not the Write tool.
* From v2.1.228, it blocks both Edit and Write, with "File is covered by a Read deny rule in your permission settings and cannot be edited" (or "cannot be written" for Write).

NotebookEdit isn't covered by `Read` deny rules. For files that must stay untouched, he keeps the `Read` rule and adds an `Edit` deny rule for the same path.